A municipal water utility has inherited control-room reporting scripts that nobody fully understands. The maintainer wants an agent's help refactoring them, provided nothing the agent tries goes ahead until she has looked at it.

A toolset-wide permission policy in Claude Managed Agents (beta) gives her that. Setting `always_ask` in the `default_config` of the agent toolset, `agent_toolset_20260401`, makes every call to its tools wait for approval. In the Python SDK:

```python
agent = client.beta.agents.create(
    name="Coding Assistant",
    model="claude-opus-5-6",
    tools=[
        {
            "type": "agent_toolset_20260401",
            "default_config": {
                "permission_policy": {"type": "always_ask"},
            },
        },
    ],
)
```

The explicit setting is needed because the API default for the agent toolset is `always_allow`, which runs calls unchecked. `auto` wouldn't meet her condition either, since it can run a call without approval.